**Q: How big can a memory get? And am I right that I can check sizes in Terraform without pulling the text down?**

In the Anthropic Terraform provider's `anthropic_beta_bedrock_memories` data source, a memory's `content` is UTF-8 text with a maximum size of 100 kB (102,400 bytes). You are right about checking sizes. The `content_size_bytes` field gives the size of `content` in UTF-8 bytes, and it is set regardless of `view`, the argument that controls whether the text is included. Under the default `basic` view, `content` is `null`, yet `content_size_bytes` still holds the size. Switching to `full` is necessary only when you want the text itself.